After several turns with the Claude API, a C# application can introduce a fresh system instruction by adding an entry to the conversation list. The slot for it is immediately behind a user message, where it may close the list or be followed by an assistant turn. The Anthropic C# SDK represents this `Messages` entry with the type `SystemMessageParam`.

```csharp
messages.Add(new UserMessageParam { Content = "Check the tests next." });
messages.Add(new SystemMessageParam { Content = "From now on, include type annotations." });  // last entry
```